**CONTRIBUTING: house rules for our Anthropic Terraform repository**

These rules cover the Claude Managed Agents resources that we manage with the Anthropic Terraform provider. Each one comes with its reason.

**1. Agent-owned memory documents ignore content.** Agents rewrite memory documents while sessions run. If Terraform manages the same content, an apply can overwrite their work. Any `anthropic_beta_memory` that an agent owns must include:

```hcl
lifecycle { ignore_changes = [content] }
```

**2. Treat a skill's names as permanent.** Two edits make Terraform replace an `anthropic_skill`: a new `display_name`, or a new `name` in `SKILL.md`. Replacement removes every version of the skill. If a rename is unavoidable, merge and apply a change that turns `deletion_protection` off first, then submit the rename. With protection on, the plan fails.

**3. Explain every pinned delegate.** In an agent's `multiagent` settings, the `predefined_agents` lists under `subagents` and `workflows` name the agents that can be used, and each entry decides which version of its agent runs. A literal `version` freezes the entry there, so add a comment that gives the reason.

**4. Use `self` for copies.** An agent that should hand work to copies of itself gets a `{ self = {} }` entry.

```hcl
multiagent = {
  multiagent_20261001 = {
    subagents = {
      enabled = {
        predefined_agents = [
          # Pinned until the new prompt is evaluated
          { agent = { id = anthropic_beta_agent.researcher.id, version = 4 } },
          { self = {} },
        ]
      }
    }
  }
}
```